**`claude_code.hook` span**

`claude_code.hook` is the Claude Agent SDK trace span that wraps the hooks that run for one of the logged hook events, such as `PreToolUse`. It has an extra requirement beyond ordinary beta tracing: detailed beta tracing, which means setting both `ENABLE_BETA_TRACING_DETAILED=1` and `BETA_TRACING_ENDPOINT`. Be aware of a side effect before you enable it, because that pair of variables also changes where your logs and traces go.